Not all code that is reachable early is a problem, so the Claude Security plugin separates the cases where it is wrong. Those are paths judged unintended-early on any boundary, input handled before its gating transition (a state-ordering gap), and bookkeeping defects like authentication that fails to record the crossing or state shared between connections before identity. If an attacker can cheaply drive the transition, the gap still stands and is simply easier to reach. Defects that fit none of the named shapes keep their own description. The Early Reachability Audit calls this subset of its inventory its findings.